**My manager wants a cost estimate for AI vulnerability scanning across the company, and I've never run one. What's a sensible pilot?**

Start with a single service. The practical tip in Anthropic's guidance "Preparing your security program for AI-accelerated offense" is to pick one internet-facing service that has few current owners and scan its input handling and its auth logic, the code that handles authentication and authorization. Two safeguards go with the scan: run the agent in isolation, and add a verification step so that you act only on confirmed findings. For your estimate, Anthropic says that one service done properly is a reasonable basis for working out what a broader program will cost.